**`org_invite_viewed` and `org_invites_listed` (Claude Compliance API)**

`org_invite_viewed` and `org_invites_listed` are activity types that record access to organization invites in the Claude Compliance API feed at GET `/v1/compliance/activities`. `org_invite_viewed` means that an organization invite was viewed, and its string field `invite_id` holds the tagged ID of that invite. `org_invites_listed` means that the organization's invites were listed. Both activities include an `actor`.